# Questions from an owner tightening control of skills in a Claude organization

These answers apply to Claude Team and Enterprise plans. The settings named are on the "Policy" tab of **Organization settings > Plugins & skills**.

**Can I stop users from making their own skills?**
Yes. Turn off **User-created skills**. Creating skills in Claude and uploading skill files, both allowed by default, are then blocked. Users can still enable and use the skills you provisioned and Anthropic's built-in skills.

**Does a custom role with Create skills get around that?**
No. With the organization setting off, users can't create or upload skills regardless of role, although Owners can still provision skills. The **Create skills** capability matters when the setting is on, because Enterprise users on custom roles then need it as well.

**Can I accept contributions but approve them first?**
Set **Publishing** to "Requires review." An owner approves each submitted skill or plugin before publication, and later versions too. The submitter's proposed offering can be accepted or changed at approval.

**Will turning Publishing off empty the library?**
It deletes nothing. Published items remain until an owner removes them, and shares with specific people or groups continue as before. Any publish in progress is stopped and must be redone by its author.

**What about skills shared under the older Share with organization setting?**
While Publishing is off, only their authors see them. They return for everyone, unreviewed, once you pick "Requires review" or "Open." A skill that failed a security scan remains blocked.